AWS credentials, not an Anthropic API key, authorize the example request that creates an external key config on Claude Platform on AWS. The curl command for Create External Key has no `Authorization: Bearer` header. It passes `--user "$AWS_ACCESS_KEY_ID:$AWS_SECRET_ACCESS_KEY"`, adds the header `x-amz-security-token: $AWS_SESSION_TOKEN`, and has curl sign the request with `--aws-sigv4 "aws:amz:$AWS_REGION:aws-external-anthropic"`. This signing method is AWS SigV4.